# Worked example: an enum comparison that turns false in Claude PHP SDK v1

Version 1 of the Claude PHP SDK, which uses API version `2026-10-21`, changes what happens to an enum case passed into an SDK object. Consider a tool definition built with the case `AllowedCaller::DIRECT`:

```php
$tool = CodeExecutionTool20250825::with(allowedCallers: [AllowedCaller::DIRECT]);
```

This line is still valid. Both `with()` and setters like `withAllowedCallers()` accept either a case or the value behind it. The difference is in storage. Before v1, the object held on to the case just as it was given. In v1 it holds the case's value, matching the types that the properties already declared.

Suppose the application later checks whether direct calls are allowed:

```php
in_array(AllowedCaller::DIRECT, $tool->allowedCallers, true);
```

Earlier versions found the case in the array. In v1 the array contains the value, so the check yields false. No exception is raised to flag it, and the program simply follows the other branch. Compare against the value to get the intended answer:

```php
in_array(AllowedCaller::DIRECT->value, $tool->allowedCallers, true);
```

Two things stay as they were. The JSON sent to the Claude API is the same, so inspecting a request body will not reveal the change. Objects that the SDK constructs from a response are also unaffected. The code to audit is therefore narrow: places that pass an enum case into `with()` or a setter, read the property back, and compare it with a case.